Fatima's research lab uses Claude Models on Google Cloud (Anthropic managed). She is configuring Claude Code on a new workstation and has the lab's project ID, but nobody told her which location to enter.

Claude Code reads the Google Cloud project ID for this service from `ANTHROPIC_GOOGLE_CLOUD_PROJECT`. The Google Cloud location, which Claude Code puts in the request URL, comes from `ANTHROPIC_GOOGLE_CLOUD_LOCATION`. That variable defaults to `global`, so Fatima can leave it unset unless the lab wants a different location. In `settings.json`, with the default written out:

```json
{
  "env": {
    "ANTHROPIC_GOOGLE_CLOUD_PROJECT": "<project-id>",
    "ANTHROPIC_GOOGLE_CLOUD_LOCATION": "global",
    "ANTHROPIC_GOOGLE_CLOUD_WORKSPACE_ID": "<workspace-id>"
  }
}
```

The workspace ID in the last line is required, unless Claude Code is v2.1.307 or later and `ANTHROPIC_GOOGLE_CLOUD_BASE_URL` is set.